**Different desktop failures, one reporting function**

A click aimed off the display, a screenshot that cannot be captured and an action that fails to run are different problems, yet your code reports all three to Claude identically. Only the explanatory message differs, so a single Python helper can serve them all.

```python
def error_result(block, message):
    return {
        "type": "tool_result",
        "tool_use_id": block.id,
        "toolset_name": "computer",
        "content": f"Error: {message}",
        "is_error": True,
    }
```

Pass the failed `tool_use` block and a message describing the specific problem. The return value is the error `tool_result` for the Claude API's computer use toolset, `computer_toolset_20260801`.